**Async tools: compatibility summary**

Async tools let an application on the Claude Messages API answer a slow custom tool call with `status: "running"` and deliver the outcome later.

- **Supported:** prompt caching, thinking blocks in earlier responses, token counting, context editing, compaction at a token threshold, structured outputs, mid-conversation tool changes, the advisor tool, and forced tool use where the model and the thinking setting allow it.
- **Supported with limits:** server-side fallback, the `thread` field, server tools, the MCP connector and programmatic tool calling. Calls of the last three can't be async.
- **Not available:** batch processing and compaction on demand.